"Which model do we have to lock in so bakers can see the recipe line behind each tip?" asks the product manager of a sourdough coaching app. She expects that this need will decide the choice between `claude-sonnet-5-6` and `claude-opus-5-6`.

It does not decide the choice. The feature she describes is citations on Claude Platform, which return the exact passages supporting each claim, and every Claude model supports citations through the Messages API. The team can pick a model for other reasons. The setting belongs to the `document` block, as this Python SDK call shows:

```python
client = anthropic.Anthropic()

response = client.messages.create(
    model="claude-sonnet-5-6",
    max_tokens=1024,
    messages=[
        {
            "role": "user",
            "content": [
                {
                    "type": "document",
                    "source": {
                        "type": "text",
                        "media_type": "text/plain",
                        "data": "Feed the starter twice a day. Rest the dough overnight.",
                    },
                    "title": "Starter guide",
                    "citations": {"enabled": True},
                },
                {"type": "text", "text": "How often do I feed the starter?"},
            ],
        }
    ],
)
```

Changing `model` to `claude-opus-5-6` also gives a request that supports citations.